A prefilled last assistant turn, known as prefill, is unsupported on Claude Sonnet 5.6. The Messages API returns this 400 error:

```text
This model does not support assistant message prefill. The conversation must end with a user message.
```

Check for it in code that comes from Claude Sonnet 4.5, Claude Sonnet 4 or Claude Haiku 4.5. Where the prefill set the output format, switch to structured outputs and update your schema keywords and response handling. Classification has an alternative, which is tools with enum fields.